**Security center: beta status**

Security center, a feature associated with security posture in the Compliance API, went out of beta on December 9, 2026 for Claude Enterprise organizations. Two other Claude Enterprise capabilities updated that same day were still in beta: the Admin API's Connectors API and Microsoft Purview sensitivity labels in the Compliance API.